**A summary request takes close to a minute: broken or normal?**

*One long agreement sent to Claude Opus 5.6 (`claude-opus-5-6`) took almost 60 seconds to summarize. Is something wrong? I have a big archive waiting.*

That timing is within what to expect: for long documents with a large number of tokens, Claude might need up to a minute to generate a summary. The way to get through a large collection in a reasonable timeframe is to send Claude API calls in parallel, with several documents being summarized at once instead of one after another. Parallelism has a ceiling, though. Anthropic's rate limits determine the maximum number of API calls that can be performed in parallel, so check them before you choose how many requests to run together.